**When an authorization server needs its own tunnel route**

An OAuth authorization server that lives inside your network, or one whose source-IP allowlist keeps Anthropic out, must be given a route on the Claude Enterprise MCP tunnel for OAuth sign-in through the tunnel. A route is a name mapped to an internal URL in the tunnel stack. Apart from these authorization servers, the only things to route to are MCP servers that require OAuth, so an MCP server without that requirement should not get a route.